The Qodo plugin for Claude Code works by connecting to Qodo's AI-powered code quality platform. It uses that connection for two jobs. The first is retrieving relevant coding rules before code is written or refactored. The second is resolving review feedback on a pull request (PR) while the user stays inside the agent session. The plugin's marketplace listing also claims that it enforces an organization's coding standards consistently across the entire development lifecycle.